**Q: I juggle several background sessions in Claude Code. How do I get told when one is stuck waiting on me, or when one is done?**

Match two `Notification` hook types. `agent_needs_input` fires when a background session starts waiting on your input while agent view is open in a terminal. `agent_completed` fires when a background session finishes or fails, and only while agent view is open in a terminal, so it won't reach you with that view closed.

`agent_needs_input` has two further triggers in terminal sessions, both once you haven't typed for about six seconds: an agent team teammate's terminal setup question (Claude Code v2.1.248 or later), and auto mode's notice about classifier request charges.